**Hiding an unreleased product from a partner's service**

A board-game publisher is developing rules assistants for an unannounced title on Claude Models on Google Cloud (Anthropic managed). An outside partner's service already calls Claude in the publisher's Google Cloud project, and it must stay away from the new title's resources. The first plan was to add another workspace.

A new workspace won't block the partner. Identity and access management (IAM) roles are granted on the Google Cloud project and reach every workspace in it. When a person or service must not reach certain resources, those resources belong in a separate Google Cloud project.

The publisher should budget time for setup. Every project has its own Anthropic organization, so the account setup has to be done again in the new project, beginning at step 2, which is enabling the services.